"Is anything waiting for our machines right now?" An operations engineer at a video rendering shop wants that answer on a status screen. The shop runs its agents' tasks on its own hardware and reaches Claude through Claude Platform on AWS, and so far the engineer has guessed at the backlog by reading logs.

The endpoint that lists pending work for a self-hosted sandbox gives the answer directly:

```
GET /v1/environments/{id}/work
```

Here `{id}` identifies the environment. This endpoint became available on Claude Platform on AWS on June 10, 2026. Access there is granted through IAM actions, and `GetEnvironment` is the action that authorizes this call. The engineer allows `GetEnvironment` for the identity behind the status screen, then has the screen call the endpoint and display the pending items it returns.